**Different starting models, one fix for thinking settings**

Picture two services being moved to Claude Opus 5.6 (`claude-opus-5-6`) on the Messages API. One ran on Claude Sonnet 5.5 and skipped up-front thinking. The other ran on Claude Opus 4.5 and gave thinking a token budget, as Claude Opus 4.6 and 4.1 code can also do. After a model ID swap alone, each gets a 400 error, caused by `thinking: {"type": "between_tools"}` in the first and `thinking: {"type": "enabled", "budget_tokens": N}` in the second. Both services should switch to `thinking: {"type": "adaptive"}` and control the amount of thinking with `output_config.effort`.